The Zoom Contact Center endpoints "List voice call logs" and "List SMS logs" each appear twice in the Logs table of the Zoom plugin's granular OAuth scopes reference, once with an `admin` suffix and once with a `master` suffix. The four scopes are:

```
contact_center:read:voice_call_log:admin
contact_center:read:voice_call_log:master
contact_center:read:sms_log:admin
contact_center:read:sms_log:master
```

The other log endpoints in that table, the message history lists, show only an `admin` scope.